Every morning a sailing club's C# program turns forecast data into a plain-language briefing with Claude. The volunteer who maintains it signs in with an API key and added `ANTHROPIC_WORKSPACE_ID` to the container's environment, assuming the workspace ID would then go out with each request.

That assumption is wrong for this setup. When the Anthropic C# SDK authenticates with an API key, setting `ANTHROPIC_WORKSPACE_ID` sends no header. The volunteer can supply the header explicitly through `ClientOptions.ExtraHeaders`, which attaches its entries to every request from the client:

```csharp
using System.Collections.Generic;
using Anthropic;
using Anthropic.Core;

AnthropicClient client = new(new ClientOptions
{
    ExtraHeaders = new Dictionary<string, string> { ["anthropic-workspace-id"] = "wrkspc_..." },
});
```

The options object goes into the constructor, because `new AnthropicClient { ExtraHeaders = ... }` is a compile error.